**Files, Skills and toolsets in Anthropic C# SDK 12.41.0**

Version 12.41.0 of the Anthropic C# SDK, dated 2026-08-19, marked the Files API and the Skills API as generally available (GA). Two toolsets were added alongside them, one for computer use and one for browser use. On the client side, the release supplied helpers for accessing the workspace ID that appears in response headers.